Within its `match` block, a Workload Identity Federation (WIF) rule on Claude Platform can populate four matchers: `subject_prefix` (a string), `audience` (a string), `claims` (a map of string to string) and `condition` (a string holding a Common Expression Language, or CEL, expression). The block decides whether Anthropic accepts an incoming JWT from an identity provider. Populated matchers combine as a logical AND, so the JWT is accepted only when each of them passes. A rule that sets `subject_prefix` and `audience` therefore needs both the subject check and the audience check to succeed.